**Q: Where does the Claude Agent SDK save conversations, and can another machine pick one up?**

By default, the Claude Agent SDK writes each session's transcript to JSONL files under `~/.claude/projects/` on the local filesystem, so a host with a different filesystem doesn't have them. To share sessions, supply a `SessionStore` adapter, an object that mirrors those transcripts to a backend you run, such as an object store, a key-value store, or a database. A session created on one host can then be resumed on another, provided that the second host runs from a matching working directory. In TypeScript, with `store` as your adapter and `sessionId` saved from the first run, the resuming call looks like this:

```typescript
query({
  prompt: "Summarize what those files do",
  options: { sessionStore: store, resume: sessionId },
})
```